A language-tutoring app in TypeScript serves many learners through one backend. Its developer wants a record on the Claude side for each learner and a way to mark a request as belonging to that person. So far she has been typing the learner's id into the prompt text.

User profiles in the Claude API fit this goal. In the TypeScript SDK they are in the non-beta namespace, so the calls hang directly off the client. `client.userProfiles.create(...)` makes a profile, `client.userProfiles.retrieve(id)` fetches one, and `client.userProfiles.list()` lists them. The profile id that comes back is passed as `user_profile_id` on a message request:

```typescript
const response = await client.messages.create({
  model: "claude-opus-5-6",
  max_tokens: 16000,
  user_profile_id: profileId, // the returned profile id
  messages: [{ role: "user", content: "Quiz me on Spanish verbs." }],
});
```

Here `profileId` is the app's own variable holding that id.